With Claude Platform on AWS, fourteen models support adaptive thinking, and the list is the same for the Messages API and Managed Agents. It holds Claude Fable 5.2, 5.1 and 5; Claude Opus 5.6, 5.5, 5, 4.8, 4.7 and 4.6; Claude Sonnet 5.6, 5.5, 5 and 4.6; and Claude Haiku 5.5. No Claude Mythos model is on it. Adaptive thinking is the mode in which Claude decides for each request whether to think.